# Interview question: one request, three requirements

**Question.** A Python service uses the MCP connector, the beta feature that links Claude Messages API requests to remote Model Context Protocol (MCP) servers. It must receive charts from a tool, pin server tool lists, and add a server midway through a conversation. Which betas does it send?

**A weak answer** lists `mcp-client-2026-09-15` for pinning and `mcp-client-2026-11-21` for images. The candidate has treated connector versions as add-ons. Each `mcp-client` name switches on a separate version, and pairing `mcp-client-2026-11-21` with any other `mcp-client` header produces a 400 error.

**A strong answer** starts from what each version offers:

- `mcp-client-2025-11-20`: no pinned tool lists, no images from tools.
- `mcp-client-2026-09-15`: pinned tool lists, no images.
- `mcp-client-2026-11-21`: pinned tool lists and images, except images that the API leaves out.

The newest header covers the first two requirements alone, provided the service's platform accepts it. The third requirement belongs to a different beta, `inline-tools-2026-09-15`, which is sent in addition to a connector header that supports pinning (`mcp-client-2026-09-15` or `mcp-client-2026-11-21`). Betas for other features may accompany the one MCP header.

With the Python SDK, both names go in the `betas` argument of `client.beta.messages.create`:

```python
betas=["mcp-client-2026-11-21", "inline-tools-2026-09-15"]
```

Over raw HTTP, they share one header, separated by a comma:

```
anthropic-beta: mcp-client-2026-11-21,inline-tools-2026-09-15
```

**Extra credit.** The candidate mentions that an image from an MCP server reaches Claude before application code can inspect it and can contain text meant to steer Claude, so the service should connect only servers it trusts.